**I just installed the market-researcher plugin from anthropics/financial-services. Do I have to say "sector overview" word for word to get an industry report, or will other wording do?**

Other wording works too. The description of the sector-overview skill lists six trigger phrases: "sector overview", "industry report", "market landscape", "sector analysis", "industry deep dive" and "thematic research". A request for an industry deep dive or a market landscape therefore matches the skill's triggers just as a request for a sector overview does. All six phrases point to the same skill in Anthropic's market-researcher agent plugin, which builds industry and sector landscape reports covering market dynamics, competitive positioning, key players and thematic trends.